"Can't we just tick the box?" asks a developer at a company that makes call-center coaching software. Years ago the company signed a Business Associate Agreement (BAA) with Anthropic, and it also has Legacy Zero Data Retention (ZDR). Now it wants clients to choose where Claude safety data is stored.

That choice comes with Enterprise Frontier Safeguards (EFS), which approved companies can offer to customers in beta. For a company holding both a BAA and Legacy ZDR, the route is to use EFS in a new organization.

The box the developer means is the confirmation that the current organization is free of protected health information (PHI). The company must not give that confirmation for its current organization. The rule covers both channels: the Verification Portal and the company's Anthropic account team.